**Q: After `/maker-setup` has fetched the repo, what gets run, and do I have to touch the Cardputer myself?**

The second step of the cwc-makers plugin's `/maker-setup` command tells Claude to invoke the `m5-onboard` skill, which the plugin's README describes as the full provisioning playbook. Claude follows that skill to run this from inside `build-with-claude/`:

```
onboard/scripts/onboard.py --apps buddy
```

You do have one thing to do by hand. The command instructs Claude to surface the download-mode button prompt to you, and the README identifies this as the one physical step: pressing the download-mode button on the back of the Cardputer-Adv. The README says onboarding detects the device, flashes UIFlow 2.0 firmware, and installs the Claude Buddy + Hello + Snake app bundle.